**Q: My Claude Security scan came back with no findings, and honestly it feels thin. Shouldn't it list a few "maybe" issues so I know it tried?**

No. The report spec for the Claude Security plugin for Claude Code treats "No findings" as a complete report. It holds that writing such a report well, stating what the scan covered and what it did not, is "more valuable than a page of maybes." The rule is titled "No hedging, no padding," and it works in both directions. The writer of `CLAUDE-SECURITY-RESULTS.md` must not inflate a nit to look thorough, and must not soften a real finding to be polite about the code. To judge how much an empty result means, read the report's Coverage section, which says what was examined and what was not.